`onCommandReceived` and `onCommandChannelConnectResult` are the two command channel callbacks on `IZoomVideoSDKDelegate`, the C++ interface for session events in the Zoom Video SDK for Linux. The API reference in the partner-built Zoom plugin (anthropics/knowledge-work-plugins) gives the first a sending user and a command string, and the second a single boolean named `isSuccess`.

```cpp
// Commands
virtual void onCommandReceived(IZoomVideoSDKUser* sender, const zchar_t* strCmd) = 0;
virtual void onCommandChannelConnectResult(bool isSuccess) = 0;
```